**What the Automox MCP server lets users do**

The Automox MCP (Model Context Protocol) server connects Claude to an Automox environment. According to its Claude marketplace listing, it lets users manage devices, check compliance posture, run policies, prepare for Patch Tuesday, browse the worklet catalog and drive Splashtop remote-control sessions. The listing adds "and more" after these six examples and says that all of it is done by asking Claude.